`~/.mcp-inspector/secrets.json` is where MCP Inspector v2 stores secrets when it cannot reach the OS keychain. That happens on Linux without libsecret or a running Secret Service, on a headless server or SSH session with no D-Bus session, and on Android/Termux. The switch is automatic, and the file is unencrypted unless a key is supplied. Only two signs reveal it: a warning on stderr when the store is selected, and a footer in the web client's settings dialogs.